**Q: I passed a Zod-generated schema to `query()` in the TypeScript Claude Agent SDK and the agent ran fine. Now how do I get from the stream of messages to an object of my own type?**

Pick out the successful result message first, then let Zod parse its data. Four checks come before parsing: `message.type` is `"result"`, `message.subtype` is `"success"`, `message.is_error` is false, and `message.structured_output` exists. Next, call `safeParse` on your Zod schema, and read `parsed.data` only when `parsed.success` is true.

```typescript
const FeaturePlan = z.object({ feature_name: z.string(), summary: z.string() });
type FeaturePlan = z.infer<typeof FeaturePlan>;

// inside the for await loop over query()
if (message.type === "result" && message.subtype === "success" && !message.is_error && message.structured_output) {
  const parsed = FeaturePlan.safeParse(message.structured_output);
  if (parsed.success) {
    const plan: FeaturePlan = parsed.data;
    console.log(plan.summary);
  }
}
```

At that point `plan` is fully typed, so properties such as `plan.summary` get autocomplete and type checking.